**After I approve a custom tool call in Claude Managed Agents, who runs it: my loop or the tool runner?**

The runner. With the TypeScript session tool runner (`client.beta.sessions.events.toolRunner`), your event loop only decides, and the runner executes. Add `agent.custom_tool_use` to the branch that already confirms `agent.tool_use` and `agent.mcp_tool_use` events whose `evaluated_permission` is `"ask"`:

```typescript
case "agent.custom_tool_use":
case "agent.tool_use":
case "agent.mcp_tool_use":
  if (event.evaluated_permission === "ask") {
    await client.beta.sessions.events.send(session.id, {
      events: [{
        type: "user.tool_confirmation",
        tool_use_id: event.id,
        result: (await approve(event)) ? "allow" : "deny",
      }],
    });
  }
  break;
```

`approve()` is your own function, and it should deny when the run is unattended. Leave any call to the tool itself out of the loop. The runner never sends confirmations, so this branch is required. Use the latest SDK, since older runners can run denied calls.